**How many activities come back per request**

A request to the Claude Compliance API's `GET /v1/compliance/activities` returns at most 100 activities unless you ask for a different number. You can raise that ceiling as high as 5000 or lower it to 1 by setting `limit`. A short page does not signal the end of the data, so keep paging until the response shows `has_more` as `false`.

```
GET /v1/compliance/activities?limit=5000
```